A question about investing $500/month at a 7% annual return for 20 years is the example first prompt for the Claude Managed Agents × CopilotKit finance assistant. Suggesting a prompt like it, and drawing attention to the per-session Console trace URL that appears in the server logs, are tasks that the project's `CLAUDE.md` gives Claude Code. Both happen after the user has started the copilot-kit-ag-ui quickstart with `npm run dev` and opened http://localhost:5173.